A warning, a temporary ban and permanent removal from project participation are the three possible consequences of breaking the conduct rules of the anthropics/anthropic-sdk-rust project on GitHub. Project maintainers determine the outcome. Maintainers are not exempt, since one who fails to follow the rules or to enforce them may meet those same penalties. The terms are set in the "Enforcement" part of the Code of Conduct for the Anthropic SDK for Rust.